The Pop Ups & Forms - Poptin plugin in the Claude marketplace contains three components. One is a connector, Poptin Popups and Forms, which connects to `mcp.popt.in`. The other two are skills. `analyze-poptin-popups-and-forms` covers reviewing performance and rankings, and `manage-poptin-popups` covers inspecting and managing existing popups and embedded forms in Poptin.